**Box's remote MCP server in Claude Desktop on third-party inference**

Box's remote MCP server, at `https://mcp.box.com`, is the connection through which Claude works with an organization's Box content when Claude Desktop is deployed on third-party inference, meaning that conversations go to the organization's inference provider. Two pieces make the connection possible. A Box admin creates an OAuth client for the server, and each device runs a client secret helper script, a small script that supplies that client's secret.